To place the complete content inside an MCP (Model Context Protocol) tool result, rather than a pointer to it, a tool supplies that content as `text` or as `blob`, along with its `uri` and `mimeType`, in a nested object. The tool-design reference in Anthropic's `build-mcp-server` skill, from the `mcp-server-dev` plugin, lists this content type as the embedded `resource`, whose `type` value is `"resource"`:

```
{ type: "resource", resource: { uri, text|blob, mimeType } }
```